Birders using a species-identification app can tap "check recent sightings online" at any point in a chat. The backend responds by adding internet search to the next request, and the long cached field-guide prompt is processed from scratch.

In the Claude API, toggling web search invalidates the system and messages prompt caches. Toggling citations has the same effect. An app that wants to keep those caches should settle both settings when a conversation starts and hold them steady.

On models with preserved thinking, the tap carries a second risk. Adding the web search tool counts as an edit to the tools, which invalidates the thinking blocks that follow the edit. If the app sends those blocks back, the request can return a 400 error. Changing tools by appending a message, rather than editing the original request's tool list, avoids that error.